**Q: New to administering Claude Code. After I save server-managed settings, when do developers' machines pick them up?**

Claude Code fetches server-managed settings, the configuration that Team and Enterprise Owners set in the claude.ai console, from Anthropic's servers at startup. During active sessions it polls for updates hourly. Most updates then apply to the running session without a restart, though some keys take effect only at the next launch.

One kind of client works differently. A client signed in through a Claude apps gateway gets its settings from the gateway instead, and it waits for that fetch before the session starts. The usual first-launch and cached-launch behavior for the fetch from Anthropic's servers doesn't apply to such a client.